**Checking contracts in natural language through Claude**

Someone who wants to ask in everyday words where a contract stands, what has recently happened to it, or how far its signers have got will find a Claude marketplace plugin offered for those three checks. Contract status, recent activity and signer progress are the things its listing says can be looked up using natural language. That plugin is Signeasy, and its marketplace address is claude.com/marketplace/plugins/signeasy.